Every conformance test is green on the Model Context Protocol (MCP) SDK that Ingrid sponsors from her company's open source office. Yet the maintainers have been pulled onto other work, and bug reports have sat untouched for six weeks. She asks whether passing tests protect the project's official rank.

They don't fully protect it. In the MCP SDK tier system, an SDK may also be relegated, meaning moved to a lower tier, if issues remain unaddressed for two months. A Tier 1 SDK faces a further ground: the SDK Working Group may relegate it if it consistently fails to surface specification deprecations as the Tier 1 SDK Obligations require.

The SDK Working Group decides each relegation and records it with its rationale. Ingrid's step is to get maintainer time on the backlog before the two-month mark.